**`|| true` and the exit-zero rule for Claude Code setup scripts**

`|| true`, appended to a non-critical command in a Claude Code cloud environment's setup script, keeps an intermittent install failure from failing the whole script. It matters because the script must exit zero. When a setup script exits non-zero, the cloud session either fails to start or starts without whatever the script failed to install. For example, if ShellCheck is optional:

```bash
#!/bin/bash
apt update && apt install -y shellcheck || true
```